Administrators who plan to enable Claude's Research capability and the Google Workspace integration across an organization are offered implementation guidance in an Anthropic webinar. That guidance is one of three listed learning topics; the other two are how Claude uses Research to conduct multiple searches, and live demonstrations with emails, calendar events, documents and web searches. The session, available on demand, is Anthropic's Claude for Work webinar on Research and the Google Workspace integration.